**Questions and answers about Access Transparency**

*What does the feature provide?*
Access Transparency gives an organization on Claude Platform an audit trail of occasions when Anthropic personnel access its data. The trail is read through the Compliance API.

*Why would someone at Anthropic view our content?*
Access happens for safety review or incident response and for nothing else. A published reason code is required for it to occur.

*Can an automated system create an event?*
It can create one kind. When automated processing initiates content preservation, a `cmek_preserve` record is generated. CMEK is short for customer-managed encryption key. The `anthropic_access` event is reserved for human views.

*How can we check that events weren't altered?*
Use your organization's transparency log, a beta feature. Once the log exists, every event recorded afterward is also committed to it. Entries can only be appended, the record is signed, and you can verify it without depending on Anthropic's serving systems.

*Who can get it, and how?*
Eligible customers can. Read your contract terms or ask your Anthropic account representative about eligibility. For the whole organization, the request goes to that representative, and Anthropic turns the capability on at the organization level after confirming that you meet the criteria.

*Could one of our admins disable it?*
An admin can't do so through the Claude Console or through the API, because neither allows Access Transparency to be turned off.